**If my tool fails, do I just log it and send nothing?**

*Chatty question, sorry: my weather tool times out now and then. In a Claude Managed Agents (beta) Python client, I've been swallowing that quietly.*

Send a result anyway. Anthropic's reference loop (Python 3.11+, `anthropic` 2.19.0+) catches the exception and reports it as the call's result:

```python
is_error = False
try:
    text = await call_tool(call.name, call.input)
except Exception as error:
    text, is_error = f"Tool failed: {error}", True
event = {
    "type": "user.custom_tool_result",
    "custom_tool_use_id": call.id,
    "content": [{"type": "text", "text": text or "(no output)"}],
    "is_error": is_error,
}
```

`call_tool` is your own async function, and `call` is the `agent.custom_tool_use` event. The exception never escapes into the loop, and `is_error` marks the failure. The `text or "(no output)"` fallback keeps the content block from ever being empty.